Dynamic workflows in Claude Managed Agents (beta), the multi-phase plans that an agent writes to split work across threads, have recurring flaws worth checking in a review. One is a phase that relies on a list which may turn out empty. Another is the meaning that the workflow's prompts give its agents for words like "passed" or "confirmed". A third is a value returned by one phase that no later phase uses or checks. No stream or endpoint returns the workflow, so reading it means asking the agent, which is a paid turn and yields the agent's own copy.